A main chat in a Cowork project is a place where people state what they need, after which Claude launches threads that run simultaneously and reports back. In third-party (3P) deployments this required an administrator's choice from Claude Desktop v18.57950.1 (2026-12-08), since the default was off. Main chats created on 18.57950.0 stayed readable in that state but accepted no further messages. The value that enables the feature is `true`, on the key `projectCoordinatorEnabled`.